`validate-plugins` is the gate among the three plugin marketplace CI actions in the GitHub repository anthropics/claude-plugins-community, which its README marks as deprecated. The action checks a numbered set of invariants, I1–I11, and runs this command on the marketplace and on changed plugins:

```bash
claude plugin validate
```

Its only required permission is `contents: read`, and it needs no secret.